**Naming one workspace on an action that spans the account**

A property-maintenance company's cost dashboard needs the names of all its Claude workspaces. The developer, following the team's habit of attaching a specific resource to every grant, writes the listing permission against a workspace ARN and wonders why that scoping accomplishes nothing.

On Claude Platform on AWS, `aws-external-anthropic:ListWorkspaces` is account-scoped, and specifying a workspace ARN on an account-scoped action has no effect. It belongs in a separate Allow statement with `"Resource": "*"`, apart from actions such as `GetWorkspace` that are granted on workspace ARNs:

```json
[
  {
    "Effect": "Allow",
    "Action": "aws-external-anthropic:GetWorkspace",
    "Resource": "arn:aws:aws-external-anthropic:*:*:workspace/*"
  },
  {
    "Effect": "Allow",
    "Action": "aws-external-anthropic:ListWorkspaces",
    "Resource": "*"
  }
]
```

A custom policy must also grant `sts:GetWebIdentityToken` and `sts:TagGetWebIdentityToken`, which every caller of the platform needs.